**What's the catch with A-2201?** (account-intelligence breakout, Claude Agent SDK workshop)

Usage metrics make account A-2201 look healthy, but its executive sponsor has just left. The churn-signals knowledge base in the account-intelligence breakout of anthropics/agent-sdk-workshop flags that departure.

With a lazy prompt, the agent concludes "easy renewal." With a thorough prompt, it arrives at "find a new champion first," which is the result the exercise rewards. The case is tricky by design: this Python Claude Agent SDK workshop includes such scenarios so attendees practice writing prompts that get the right answer when the obvious reading of the data points the wrong way.